**Q: We're thinking of placing our Zoom Meeting SDK Web app inside an iframe on another page. I've heard that can interfere with gallery view. True?**

Yes, it can. The partner-built Zoom plugin for Claude, in its Meeting SDK Web reference "Web: SharedArrayBuffer and Gallery View", advises against embedding the app in contexts that break cross-origin isolation, and it names some iframes and proxies as such contexts. Isolation matters because the reference traces many gallery view and performance issues to its absence. The warning covers some iframes and proxies, not every one of them. To see whether your embed is affected, check `window.crossOriginIsolated` in the browser DevTools console; it should be `true` for features that depend on SharedArrayBuffer.